The **Project ID** column appears in the file produced by **Export CSV** on claude.ai's spend by project or tag page, under **Organization settings**, when the data is grouped by project. Using it requires a role that can view spend by project. Classic projects and projects in the new projects experience are both included, so the file supplies IDs of either kind for the beta project tag endpoints. Any project that isn't open to the whole organization shows **Private project** where its name would be.